**A conversation about running Claude on Google Cloud or Azure**

"Our bill already goes through Google Cloud," the newer engineer said. "Does that settle where we call Claude?"

"It's a good reason to look at a cloud platform API," her colleague replied. "Those fit existing cloud commitments and consolidated billing, they use the provider's IAM, and they serve teams with specific compliance requirements. The first-party Claude API is the pick for a new integration, full feature access, the latest models directly, or billing and support from Anthropic. On the clouds, feature availability varies by platform."

"Google Cloud is one platform, though."

"It's two. Anthropic operates Claude Models on Google Cloud (Anthropic managed). Claude Models on Google Cloud (Google managed) is partner-operated."

"And the Azure team?"

"They'd use Microsoft Foundry, which Anthropic operates."

"We want Claude Managed Agents, the managed agent infrastructure with its beta Agents, Sessions and Environments APIs. Can either team use it?"

"Outside the first-party API, three cloud platforms offer it: Amazon Bedrock, Claude Platform on AWS, and the Anthropic managed option on Google Cloud. So on Google Cloud you'd pick Anthropic managed. Foundry and the Google managed option aren't among the three."

"If Anthropic operates the platform, do the first-party size limits carry over?"

"Not for Messages and Token Counting. The first-party API accepts 128 MB there. Foundry, Claude Platform on AWS and Google Cloud (Anthropic managed) each support up to 32 MB. A 60 MB Messages request fits the first-party limit and none of those three. Check the platform's documentation for current values before you commit."